**How to move between Claude Design and Claude Code**

Anthropic's beta update of June 17, 2026 made it easier to go from design to code and from code to design. These steps use the commands introduced in that announcement.

**1. Check that Claude Design is turned on.** As of June 17, 2026, it was in beta on paid plans. Pro, Max, Ultra and Team had it on by default. On Enterprise it was off by default until an admin turns it on, so an Enterprise user may need to ask an admin first.

**2. Pull in the design system.** The command that brings a design system into Claude Design is:

```
/design-sync
```

Since the update, Claude Design keeps to a user's design system across projects.

**3. Work on the design.** Edits can be made directly on the canvas. The same release also connected Claude Design to more of the tools that users work with.

**4. Hand off the result.** Once a design is finished, it can be handed to Claude Code.

**Starting from the code side.** Work does not have to begin in Claude Design. A user who is already in a Claude Code session can start from there with this command:

```
/design
```

The two commands have similar names and different jobs. `/design-sync` pulls in a design system, while `/design` is the way to start from a Claude Code session.